**Nobody on my team is much of a programmer. If we wanted our own security agents in CrowdStrike's Charlotte AI, would we have to write code for them?**

No code is needed. Custom agents are built with Charlotte AI AgentWorks, the part of CrowdStrike Charlotte AI that is meant for custom agent development. With AgentWorks, defenders use natural language to do three things: set goals, define data and control agent behavior. The Claude Marketplace listing states that this happens "without writing code". AgentWorks also covers more than the first build. The listing says that it lets any team quickly build, test, deploy and manage trusted security agents, so testing and ongoing management are part of it too.